After a cooking app began showing which cookbook passage backs each tip, its input token numbers crept up a little. The recipes and the user questions were unchanged, so the developer went hunting for duplicated text in the request.

Nothing is duplicated. Setting `"citations": {"enabled": True}` on document blocks in the Claude API, as written in Python, turns on the citations feature, and that brings a slight increase in input tokens. There are two causes. The feature makes additions to the system prompt, and it chunks the documents, splitting plain text and PDFs into sentences that can be cited. Citations work with token counting, so the developer can use that feature on requests with citations enabled. On the output side, the `cited_text` field holding each quoted passage does not count toward output tokens.